**Active** is a status that a customer-owned Amazon S3 bucket can show under **Storage destinations** in the Claude Console when you use Enterprise Frontier Safeguards (EFS, in beta). The bucket can reach this status before the workspace's change takes effect, so **Active** doesn't mean that objects are arriving. An **Active** bucket with no new objects is expected during the wait, even when setup succeeded.